`/claude-api harness-audit` is a command added in Claude Code 2.1.335. It finds agent harness code that was written for older models and proposes fixes as a diff. The kinds of code it looks at are loop limits, sub-agents, context management, injected reminders and session-start code.

```
/claude-api harness-audit
```